**The `text` block after a prefill migration**

Once a Claude Messages API request no longer uses a prefill (a final `assistant` message that Claude continued), the response's `text` block holds the answer by itself. Don't join it to the old prefill text. A `thinking` block can come before it in `content`, so Python code should select it by type, not by position. With `message` as the response from the `anthropic` SDK:

```python
letter = next(block.text for block in message.content if block.type == "text")
```